**Fixing `Refusing to execute batch script`**

`Refusing to execute batch script` goes away once the Python Claude Agent SDK on Windows has a native executable in place of a batch script. There are three routes:

* Point `ClaudeAgentOptions(cli_path=...)` at a `claude.exe`, or remove the option.
* Install Claude Code natively in PowerShell:

```powershell
irm https://claude.ai/install.ps1 | iex
```

* On x64 Windows, install the `claude-agent-sdk` wheel, which bundles `claude.exe`.

The SDK skips discovery while `cli_path` is set, so a native install alone cannot take effect until that option is changed or removed.